# Troubleshooting: turning off "Let members request connectors" leaves no `connector_requests_opted_in` entry

**Symptom.** An admin turns off the "Let members request connectors" switch. A script that reads the Claude Compliance API feed (`GET /v1/compliance/activities`) searches the `updates` arrays of `ClaudeOrganizationSettingsUpdated` activities for `connector_requests_opted_in` and finds nothing new.

**Cause.** That update type tracks the organization's opt-in to connector requests, the feature through which members ask the organization's owners to add a connector. The switch sets the opt-in only the first time it is turned on. If that entry shows a null `previous_value`, the organization had never opted in or out before.

Later flips are logged under another type. Switching it off, or back on, produces a `disabled_admin_request_types` change in which `enable_connector` joins or leaves the list.

**Fix.** Watch both types. Use `connector_requests_opted_in` for the first activation and `disabled_admin_request_types` for each toggle after it. Keep paging until `has_more` is `false`, since a page can hold fewer than `limit` activities while more remain.

**Nearby types that are easy to mistake for it.** Two Claude Desktop settings have their own update types and say nothing about connector requests:

- `claude_desktop_local_mcp_servers_disabled` follows "Allow local MCP servers", which decides whether members may add MCP servers that run on their computer. The value runs opposite to the label: true means the setting is off, while false or null means it is on.
- `claude_desktop_extensions_blocked` is logged when the option "Block all desktop extensions" is chosen or cleared. That option blocks every desktop extension, including the ones on the organization's desktop extension allowlist. A `current_value` of true means it is chosen, and false or null means it is not.